# Lab exercise: tighten an agent's constraints, then read the session log

This exercise uses Claude Managed Agents (beta header `managed-agents-2026-04-01`) and the Python SDK. You need a `client`, an existing coding `session` with no tool call pending, and an agent whose primary model supports mid-conversation system messages.

**Step 1: revise the constraints.** Suppose a code freeze begins while the session is open. Revised constraints are one of the uses for a `system.message` event, which supplies system-level context mid-session. Send it with the same method that sends user events:

```python
client.beta.sessions.events.send(
    session.id,
    events=[
        {
            "type": "system.message",
            "content": [
                {
                    "type": "text",
                    "text": "A code freeze is in effect. Edit test files only.",
                },
            ],
        },
    ],
)
```

The `content` list has a single text item here. Any count from 1 to 1,000 is accepted.

**Step 2: read a failure correctly.** A `model_does_not_support_mid_conversation_system` validation error means that the primary model can't take system context injected mid-conversation. The cause is the model, so rewording the text won't clear it.

**Step 3: give the agent work.** Send a `user.message` event with a task and let the turn finish.

**Step 4: print the history.** Retrieve every event that the session has recorded and show two fields of each:

```python
events = client.beta.sessions.events.list(session.id)
for event in events.data:
    print(f"[{event.type}] {event.processed_at}")
```

The loop runs over `events.data`, which holds the returned events. Each output line pairs an event's `type` with its `processed_at` value.

**Check your understanding.** For how long does the freeze text from step 1 apply? It applies to the accompanying turn and all subsequent turns.